`total_cost_usd` on a Claude Agent SDK result message covers only the current call when that `query()` call is independent, meaning that it uses no `resume` or `continue` option. To track spend over several such calls in TypeScript or Python, the app adds them up itself, taking the last `total_cost_usd` from each call, since a call can yield several results that each hold its running total. The sum remains a client-side estimate and is not authoritative billing data.